Reprise is a plugin listed on the Claude marketplace at claude.com/marketplace/plugins/reprise. Its tagline there reads "Build product tours & live sales demos." According to the listing, the plugin injects demo data and captures screens, and it does those two things in order to create interactive product demos. The page includes an "Add to Claude" link.